The Cloud execution environment in Claude Code runs code away from the user's computer. Execution happens either on VMs that Anthropic manages or on self-hosted environments that the user's organization operates. Cloud has two main uses: offloading tasks, and working on repositories that the user does not have locally. It contrasts with Local, the default environment, where code runs on the user's own machine.